**Two replays to Claude Opus 5.5, observed 2026-10-14**

An empty result, `[]`, came back when reasoning from Claude Sonnet 5.5 or Claude Haiku 5.5 was sent on to Claude Opus 5.5 with the earlier messages left as they were; nothing was flagged. Once the first user message had been edited, Opus 5.5 no longer kept the `thinking` block. The change of model was common to both runs, so the edit accounted for the difference. Preserved thinking on the Claude API labeled that drop `prefix_binding_mismatch`, the finding for a failed check that prior conversation is unchanged.